**Deciding which thinking reports deserve an alert**

An on-call alert for preserved thinking should fire only when your own code has something to repair. The Claude API reports dropped or invalid thinking blocks in `input_transformations` when the `thinking-binding-controls-2026-08-01` beta header is sent. Entries about another model (`model_binding_mismatch`) or another account (`organization_binding_mismatch`) are not yours to fix, and entries whose `type` or `reason` is unknown to your code should be skipped. That leaves one documented reason that calls for a fix: `prefix_binding_mismatch`.